A security engineer at a logistics company compares the attestation events in her SIEM (security information and event management store) with the current results from Anthropic. When the results showed an attestation with no matching event, her script wrote a made-up event into the same table as the real ones, and soon nobody could tell the two apart.

The daily Security posture check in the Claude Compliance API handles such gaps with a placeholder. The check compares two sources: attestation activities stored from the Activity Feed, and the Security posture endpoint's current results. Either can show a change that the other does not, because the feed can deliver late and the endpoint keeps no history. A placeholder stands in for whatever one of the two sources lacks. She should keep placeholders apart from her stored activities, not mixed in among them.